# Troubleshooting: the first token from the Claude API arrives slowly

**Symptom.** Users wait too long before any text appears. The measure involved is time to first token (TTFT).

**Check 1: how much input each call processes.** Four levers apply here:

- Send fewer input tokens.
- Use prompt caching on a static prefix so it is not reprocessed on each call.
- Pre-warm the cache if traffic is bursty.
- Use message threads, which avoid resending the conversation, when conversations are long or image-heavy.

**Check 2: whether the first call thinks.** Thinking on the first call pushes the first token back. The ways to prevent it depend on the model: lower the effort, use `between_tools` on Sonnet 5.5, or turn thinking off on Haiku 5.5.

**Check 3: whether another optimization caused it.** In the Claude Cookbook's latency eval (November 2, 2026), TTFT for a phone line came down to whether the first call did any thinking. Prefetching the claim, which saves the agent its first lookup, made that call think, and so did choosing Haiku 5.5. For example, Opus 5.5 at low effort with fast mode went from a p90 TTFT of 0.65 seconds to 0.92 seconds with prefetch. In that eval, model size and effort made almost no difference to TTFT, and returning bigger pages of results appeared to have little effect on it.

**Check 4: causes that these levers cannot change.** Latency also moves with traffic load, time of day, rate limits, and your own network and client. Calling the Claude API directly or through a cloud platform affects it too, as does the region.